"Do our people save Claude documents to their laptops, or send them to Google Drive or Notion?" A knowledge manager at a consultancy needs that split before writing onboarding guidance, and a staff survey drew few replies.

The Compliance API records the answer on each `claude_artifact_exported` activity returned by `GET /v1/compliance/activities`. The `export_destination` field is always present and says where the export went:

| Value | Meaning |
|---|---|
| `device` | A device |
| `google_drive` | Google Drive |
| `notion` | Notion |
| `unspecified` | A Claude Docs document served as a file or as Markdown to copy |

The last row needs care. An `unspecified` export may never have been saved, so she should report it separately and not count it as a stored copy. Values may be added over time, which makes an "other" bucket useful for destinations her report does not recognize.